**`CLAUDE_CODE_RETRY_WATCHDOG` and spend-limit errors**

`CLAUDE_CODE_RETRY_WATCHDOG` is the identifier for persistent retry mode in Claude Code. Release 2.1.239, dated August 21, 2026, changed how this mode treats two kinds of error: an organization spend-limit error and an out-of-credits error. On either one, persistent retry mode began failing immediately. Its earlier behavior had been to wait indefinitely for a reset, and the release removed that wait for these two errors.